# Questions and answers: binary and time-to-event trials in the clinical-trial-protocol skill

These answers describe the instructions that Anthropic's clinical-trial-protocol skill (anthropics/life-sciences) gives Claude for a protocol's statistical considerations.

**My endpoint is treatment success or failure. Which model applies?**
A binary primary endpoint uses logistic regression, written `logit(P[success]) = Intercept + Treatment + [Covariates]`. The output is an odds ratio with a 95% confidence interval, a Wald or likelihood ratio p-value, a risk difference and a relative risk. Chi-square is the alternative, and Fisher's exact test is used when counts are under 5.

**What changes if the endpoint is time to progression?**
A time-to-event endpoint uses Cox regression, `h(t) = h0(t) × exp(Treatment + [Covariates])`. The protocol reports a hazard ratio with a 95% confidence interval and p-value, Kaplan-Meier curves, a log-rank test and median time-to-event. Schoenfeld residuals check the proportional hazards assumption.

**Can people who withdrew consent before dosing be left out?**
The Modified Intent-to-Treat (mITT) population, used if applicable, leaves them out. It keeps randomized participants who received at least one dose of study intervention. It normally supports the efficacy analysis, and it can be primary if the protocol specifies that and gives a justification, such as never-dosed participants having had no opportunity to benefit.

**Where do the sample size assumptions come from?**
They come from similar trials, which the protocol cites with NCT numbers. The protocol also names the calculation software, with nQuery, PASS, R and SAS PROC POWER offered as examples.

**Is the resulting number final?**
It is not. A required disclaimer calls the calculations preliminary and subject to biostatistician review and validation before study initiation, and notes that updated assumptions or regulatory feedback may change the final sample size.